**Q: My Claude agent makes several model calls and runs tools in between. Which number captures how long the whole thing takes?**

That is time to last token, abbreviated TTLT. It measures how long it takes until the full task is finished, and it includes every model call and every tool run. For your agent, the clock covers all of the calls and the tool execution between them, not one request alone.

TTLT is one of two latency metrics that the `/claude-api latency-optimize` workflow offers. The other is time to first output (TTFT), which ends when the first text or tool call appears, after any thinking. When the user of a chat or agent wants the finished result, the whole task's time is usually the wait that matters.